An admin API key in Claude for Government is a read-only credential for scripts. It lets a security, finance, or reporting tool read an organization's audit events, its usage reports, or both, and nobody has to sign in for the script to work. Owners and Primary Owners create these keys for the tools that read their organization's data. When the key is created in the organization admin portal, its reach stops at that one organization.